Hana is a contract designer working from a laptop at a client's site. She has an exported file of a bracket in a shared folder, no CAD program running, and hopes Claude can produce thicker and thinner versions from the file alone.

The design-space-explore skill in the Claude for Manufacturing plugin, which generates variants of an existing CAD model, cannot work that way. It requires Autodesk Fusion on the desktop with the document open. There is no other CAD backend and no file-only path, so neither her exported file nor a different CAD package can stand in. When Fusion is not connected, the skill reports exactly what is needed rather than running degraded. To get her variants, Hana has to connect Fusion, open the bracket's base model in the desktop app, and then make her request.